**What kinds of conduct toward other people count as unacceptable at Code with Claude?**

The Code with Claude Code of Conduct lists several. Offensive verbal or written comments about personal characteristics such as gender, age, race or religion are unacceptable, as are lewd, sexually explicit or obscene language, gestures or imagery in public spaces. The list also includes deliberate intimidation, stalking or following; harassing photography or recording of any attendee without consent; sustained disruption of sessions, workshops or other conference activities; and unwelcome physical contact or unwelcome sexual attention of any kind. Clothing or behavior that is provocative, offensive or unsuitable for a professional environment is on the list too.